The setup token is the certificate option to use for a Claude Enterprise MCP tunnel when no reason for your own certificates applies. Four conditions need to hold. The deployment can be given a setup token and access to `api.anthropic.com`. The certificate authority (CA) key may sit in the deployment. You aren't deploying with `kubectl apply` or Kustomize. Your clusters don't need to share one CA.